**Questions and Answers: D&B Data Available in Claude Through D&B Hoovers**

*What data does the D&B Hoovers connector make available?*
Users of this Claude marketplace connector can reach D&B intelligence directly within Claude. The listing's examples of that data are company profiles, contacts, financials, news, trigger events, technologies in use and website visitor intelligence.

*Are financials part of it?*
Yes, financials are one of the named data types. Three of the connector's tools also refer to finance in their names: finance_geo_segment_report_link_tool, financial_health_report_link_tool and standardized_financial_reports_link_tool.

*How many link tools does the connector have?*
It has four. Besides the three finance-related names above, there is corporate_overview_link_tool. All four names are written in lowercase with underscores and finish with `_link_tool`.

*Which kinds of work was the connector built for?*
D&B Hoovers names five areas: prospecting, account planning, sales research, revenue operations and solution engineering. An account planner and a solution engineer therefore both fall within its intended audience.

*What benefit does the listing claim for those teams?*
In the listing's words, D&B Hoovers "helps teams move from signal to insight to action faster with AI-powered workflows and trusted commercial intelligence." That statement is the product's own description of itself in the Claude marketplace.